# Recipe: keeping key information alive in a Claude Opus 5.6 data-migration agent

An agent that migrates database tables over many hours gathers three kinds of information it must not lose: tool results, conversation summaries and operator decisions. Each has a weak spot on Claude Opus 5.6.

## Tool results

Context editing (beta) clears tool results from the context. Claude 5.5 and earlier models are warned before that happens, but Claude Opus 5.6 is not. Watch a full run and check that the agent stores what it will need later, such as a schema dump, before it is cleared. The memory tool is one place to store it. If the agent doesn't save in time, add the tools that return those results to the `exclude_tools` option.

## Summaries

Compaction (beta) has the model write a summary of the conversation, and Claude Opus 5.6 writes long ones. With a small `max_tokens`, the summary can be cut off or absent. Use these minimums on requests that can compact:

| Effort level | `max_tokens` |
|---|---|
| `xhigh` or `max` | at least 64,000 |
| Other levels | at least 16,000 |

## Operator decisions

Suppose an operator decides to skip a table, and the harness inserts that decision as a system message immediately after tool results. Claude Opus 5.6 might ignore text in that position, and handoff notes are exposed to the same risk. Begin the message with a line that introduces the text:

```text
The following is a decision from the operator of this migration:
Skip the audit_log table and continue with orders.
```